User-facing progress updates are the interim messages an agent writes to the person it is working for while a long task is under way. With Claude Opus 4.8, these updates come more regularly and at higher quality across long agentic traces. That makes older scaffolding worth revisiting. If your prompt contains a line such as "After every 3 tool calls, summarize progress," try deleting it and see how the model reports without it.